A developer reaching Claude through Amazon Bedrock might notice the stable status of OpenTelemetry there and plan to use API tracing. That plan would not fit, because Bedrock is not one of API tracing's supported platforms. The same is true of Amazon Bedrock (bedrock-runtime), Microsoft Foundry, and Claude Models on Google Cloud (Google managed), all listed as stable for the feature overall. On those platforms the thing to check is the availability of SDK tracing, which is defined separately.